Why would an IAM policy that is otherwise tightly limited use `Resource: "*"`? On Claude Platform on AWS, the answer can be account scope. A role that creates and lists workspaces acts on the account, so `CreateWorkspace` and `ListWorkspaces` do not work with a workspace ARN. The provisioning-automation example policy therefore limits the role by its action list: workspace creation, reading, listing, updating and archiving, with nothing that permits inference.